**Working around read-only credentials in a Claude Tag Bundle**

claude.ai is the place to edit or delete a read-only credential, because the Claude Tag API (beta, Claude Enterprise organizations only) refuses both actions. Such a credential also blocks requests whose `allowed_hosts` covers a host that it covers in the same Bundle. In that case the response identifies it in `error.details.credential_id`, and you can either leave the host out of the request or take the host off the read-only credential in claude.ai. The refused update or delete is `credential_read_only` with status `400`, and the host overlap is `credential_host_in_use` with status `409`.